A bulk job that registers existing end customers with the Claude API may start receiving `429` errors that include a `retry-after` header. The organization hasn't run out of room, since there is no cap on how many user profiles it can hold. The cause is the rate limit on creating user profiles. Your Anthropic account team can raise that limit for a bulk registration, so get in touch with them before the job starts.